The Model Hardware Standard (MHS) became available as a research preview, according to an entry in Anthropic's Claude changelog dated Aug 27, 2026. The entry carried the label Beta and stated that access is by application. MHS is a shared specification for AI agents to safely operate lab and manufacturing devices. The changelog entry was titled "The Model Hardware Standard is now available as a research preview" and listed Engineering as its department.